**Q: I'm using Claude Haiku for my eval, so I figured it would finish in a second or two. It's been sitting there for 20 seconds. Is it stuck?**

A 20-second wait is within the expected range. The Claude Academy course "Claude with Amazon Bedrock" warns that running its Python evaluation pipeline over a full dataset takes time: even with Claude Haiku, processing the dataset can take 30 or more seconds. The main function, `run_eval`, works through the test cases in a loop, and each case is sent to Claude:

```python
for test_case in dataset:
    result = run_test_case(test_case)
    results.append(result)
```

Here `run_test_case` runs and scores a single case. The course leaves optimization techniques for later, so give the first run time to complete.